An animation studio gives every film in production a separate area inside its Claude organization for script-breakdown tools. Films start, crews change and productions wrap, and a pipeline engineer wants the scheduling system to handle those moments without anyone clicking through screens.

Those areas are workspaces, and Claude Platform documents API operations that match the film's life cycle. The documented operations are create, list and archive, plus member management. The engineer can create a workspace when a film is approved, use member management as artists join or leave, list workspaces to compare them with the active schedule, and archive a workspace when production ends.

All of these are described at `https://platform.claude.com/docs/en/manage-claude/workspaces.md`, one of the pages on the Admin API for organization management.